**`max_tokens` and the 64,000 recommendation**

`max_tokens` limits how long a Claude API response can be, and an attempt cut off by it ends with `stop_reason: max_tokens`. When attempts end that way, raise `max_tokens` to 64,000. In Anthropic's internal tests, only 7 of about 18,000 turns ran longer than that, and cost per solved task did not rise. These findings are directional, not guarantees.